Priority Tier supports neither Claude Fable 5.2 (`claude-fable-5-2`) nor Claude Mythos 5.2 (`claude-mythos-5-2`). Fast mode is a different case, because both models support it in Messages API requests. The platforms on which fast mode is available are listed separately for each model, so confirm the platform for the specific model in use.